**Q: Our Claude support bot is slow. My plan is to switch models in round one, lower `effort` in round two, and adjust thinking in round three, rerunning the eval each time. Sound reasonable?**

That is the standard hill-climb pattern (change one thing, rerun a fixed eval, repeat), but it is the wrong tool when cutting latency is the goal. Start with a dedicated latency search. It measures model, `effort` and thinking together instead of one after another. Once the best of those configurations are known, it tries your remaining changes in combination on top of them. A loop that allows one change per round cannot do this kind of combined testing, so your three rounds should become a single joint measurement of model, `effort` and thinking.